**Q: If one of my tools fails while the Claude SDK's tool runner is using it, the model gets told about it instead of the SDK treating it as its own error. Is that how it works?**

Yes. The Claude SDKs share a rule that a failure inside a tool isn't an SDK failure. The tool runner sends it to the model as an `is_error` tool result. The CLAUDE.md contributor file of anthropics/anthropic-sdk-typescript records this rule with its guidance on streaming and tools. The same file treats failures from SDK- or API-specific logic differently: in the TypeScript SDK, those throw `AnthropicError` or a subclass, so callers can catch them in one place.